**Q: Does the vendor-neutrality policy in Anthropic's small-business plugin cover only the skills, or does onboarding follow it too?**

Onboarding follows it too. The connector-neutrality rule, kept in `shared/connector-neutrality.md` of the small-business plugin in the anthropics/knowledge-work-plugins repository, gives its scope as "every skill, command, reference file, and onboarding flow." Connectors are the links between the plugin and an owner's business tools, such as a ledger or a CRM. The file presents the rule as Anthropic's positioning for the plugin, "not a house preference." Its principle is that the owner's tool set decides what gets called, and the plugin never decides which vendor an owner should have.